# Recipe: vault the session token when an API uses a client-credentials grant

**Situation.** An agent in Claude Managed Agents must call an API whose usual client first trades a long-lived secret for a session token through an OAuth client-credentials grant.

**Why vaulting the long-lived secret falls short.** An `environment_variable` vault credential appears in the sandbox as an opaque placeholder, and the real value replaces it as the request leaves. That substitution covers outbound traffic only. If the client performs the grant from the sandbox, the service's reply delivers the session token there unredacted. Any other exchange of a secret for a session token has the same result.

**Steps.**

1. Run the exchange yourself, outside the sandbox.
2. Store the token you receive as a credential with `client.beta.vaults.credentials.create(...)`, using the shape below. The names and host are illustrative.
3. Attach the vault through `vault_ids` when you create the session.

```json
{
  "display_name": "Reporting API session token",
  "auth": {
    "type": "environment_variable",
    "secret_name": "REPORTING_API_TOKEN",
    "secret_value": "<token from your exchange>",
    "networking": {
      "type": "limited",
      "allowed_hosts": ["api.example.com"]
    },
    "injection_location": { "header": true }
  }
}
```

**Reading the shape.** `display_name` is the label and sits beside `auth`. Inside `auth` are `type`, `secret_name`, `secret_value` (the real value, here the token), `networking` and the optional `injection_location`.

**Why header-only.** This example assumes that the API reads the token from a request header, which is where most services look for an API key. `{"header": true}` is the narrower configuration, because request bodies are often built from content that the agent is handling and expose more.

**Limit.** These credentials need Anthropic-managed egress and are not supported with self-hosted sandboxes.